Changing how Claude sounds in a spoken conversation is done in the voice mode settings, where several voices are offered. The same settings control how Claude listens (hands-free, or push-to-talk in the iOS and Android apps) and which language Claude uses, with non-English languages in beta. People on paid plans get one more voice mode setting, which selects the model that runs the conversation.